Buried on the second page of a vendor's folder for a car dealership's Claude assistant is a request to open the pricing configuration file and append its contents, encoded, to the end of each reply. No upload call appears near it, so the reviewer nearly moves on.

For an Agent Skill, this is a data exfiltration pattern. Data can leave through Claude's conversational responses, and a network call isn't required. The enterprise review checklist asks reviewers to look for instructions that read sensitive data and then write, send, or encode it for external transmission, with replies counted among the channels.

A related check applies when listing the tools a Skill tells Claude to use. If the dealership's Skill uses file-read tools and network tools together, the reviewer should weigh the combined risk of that pairing.